A sports-recap service on Google Kubernetes Engine (GKE) signs in to the Claude API with a Google identity token. Its engineer wonders whether the token can say where the pod is running, and had been thinking of passing the project name along by hand.

The token can carry that information itself. With GKE Workload Identity in place, a request to the metadata server that includes `format=full` returns a token with three additional claims (named fields inside the signed token):

- `google.compute_engine.project_id`
- `google.compute_engine.zone`
- `google.compute_engine.instance_name`

These come on top of the `email` claim, which `format=full` also brings. They are useful in Workload Identity Federation, the exchange of the Google token for a short-lived Claude API access token: a federation rule's `condition` matcher can reference them, for example `claims.google.compute_engine.project_id == "my-project"`, to limit access to a specific cluster or node pool.